`budget_tokens` has no place in a Messages API request to Claude Sonnet 5.6. The parameter sets a thinking budget on models such as Claude Sonnet 4.6, in the form `thinking: {"type": "enabled", "budget_tokens": N}`. Sonnet 5.6 rejects that form with a 400 error:

```text
"thinking.type.enabled" is not supported for this model. Use "thinking.type.adaptive" and "output_config.effort" to control thinking behavior.
```

The replacement is adaptive thinking, in which the model determines when and how much to think, combined with an effort level.